**Working directory of a session's sandbox (self-hosted Claude Managed Agents)**

The sandbox's working directory is one of two channels that carry data for a session on a self-hosted Claude Managed Agents server. Data can reach the session through that directory, and data can leave the session through it. The second channel is the Files API, which also works in both directions. A self-hosted server has the same API as Anthropic's hosted Managed Agents service, and clients call it with the server's address and its server API key.